`/batch` is the Claude Code command for one big mechanical change that spans many files. You describe the change after the command:

```text
/batch migrate every handler to the v2 response helpers
```

Claude Code splits the work into 5 to 30 units and shows you the plan. After you approve that plan, each unit is given its own worktree (a separate checkout) and either opens a PR or reports what happened.